The Claude API's client SDKs cover Python, TypeScript, C#, Go, Java, PHP, Ruby, and Rust. Of these eight, the Rust SDK is the one marked as in beta. An overview of the SDKs is published at https://platform.claude.com/docs/en/cli-sdks-libraries/overview. They serve code that calls the Claude API, the RESTful API at `https://api.anthropic.com`.